The message “This account is already linked somewhere else” won't go away on a retry in Claude Platform's Verification Portal, since a cloud account can hold a link in just one place at a time. Start by finding out whether another organization of yours has the link. Moving the AWS account, Google Cloud project or Azure subscription is a request for your account team or Anthropic support.